**Previewing Office documents and PDFs inside a Code session**

Excel, PowerPoint, Word and PDF files became viewable inline in the Code area of Claude Desktop on 2026-09-02. From that date, one click on a file opened a preview tab, several files could be selected together, right-click menus offered more, and opened files sat in tabs next to a collapsible tree. All of this was the reworked Files pane shipped in v1.44121.1.